The "Retry and Idempotency Guardrail" closes the webhooks runbook of the Zoom plugin, a partner-built Claude plugin in Anthropic's knowledge-work-plugins repository. It says to treat Zoom webhook delivery as at-least-once, so the same event can arrive more than one time. Receivers should deduplicate by event ID, timestamp or resource key before performing side effects, and handlers should be kept safe to re-run.